NetSuite Finance Analyst, a plug-in in the Claude plugin marketplace on claude.com, covers several kinds of finance work on live NetSuite data. Its listing names financial reporting, period-close activities and cash reporting, along with three types of review: variance, aging and reconciliation. The listing also includes board-ready financial narratives with clear next actions. Using the plug-in requires the NetSuite AI Connector Service.